`store.postgres_url in <path> is not a URL the gateway can read` is a boot error from the Claude apps gateway. It means the gateway couldn't parse the Postgres URL in its configuration, so it exits. One possible cause is a URL that lists more than one host, and another is a password with an unencoded `/`, `?`, `#`, or `%`. Before v2.1.290, the same failure appears as a bare `Invalid URL` or `URI error`. To fix it, name one host in the URL and move the password into `store.password`.